A setup token for a Claude Enterprise MCP tunnel lets its holder add or revoke a certificate authority (CA) on the tunnel. An Owner creates one in claude.ai under **Setup tokens** with **Create setup token** and gives it a name. It expires after 1 day unless 7 days is selected under **Expires in**, and it is shown once. The Owner skips this step when the engineer uses their own certificates, meaning their own server certificate or their own CA.